# Worked example: reading an incoming message in Claude Code

A developer has two Claude Code sessions open, and the one named `api-worker` finishes a schema change. Its Claude uses cross-session messaging, which passes text from one of your sessions to another, to tell the second session. A dim line appears in the second session's conversation:

```text
› Message from @api-worker: Schema migration finished (ctrl+o to expand)
```

This preview holds the sender's name and the first line of the message, and a long first line would be cut with `…`. The line remains in the conversation afterward. Only the display is shortened, because Claude reads the entire message whether or not the developer expands it.

To see the rest, the developer presses `Ctrl+O`, and the transcript viewer shows the text under the sender's session name:

```text
Schema migration finished
The new column is tenant_id, and rebasing on main is safe now.
```

In fullscreen rendering, clicking a preview that omits part of the message expands it in place. A session started with `--verbose` shows full text instead of previews. Had Claude been busy and not yet received the message, the end of the transcript would list it under `Waiting to be delivered` on v2.1.309 or later.

If Claude now rebases, its tool calls are checked against this session's permission mode and rules. Had the message contained `/compact`, that would have been plain text, never executed.

Claude also received a reply address, so it can answer. The exception is a message from another machine whose sending session wasn't connected to Remote Control beforehand. Such a message has a sender name, no reply address, and can't be answered.